**Overlapping hits from a podcast archive**

A podcast search assistant splits each listener question into several sub-queries, runs them against episode transcripts, and hands Claude one tool result with a list per sub-query. Popular excerpts match repeatedly, so the same text is billed as Claude API input two or three times.

Restructure the result so each passage is printed once, tagged with the queries that returned it, and still carrying the label Claude cites it by:

```
[E42-3] (queries: "sourdough starter", "wild yeast")
...excerpt text...
```

Keeping the label means citations continue to work. Print the full passage in that single entry rather than substituting a pointer for repeats.

Two limits apply. Leave results from earlier turns as they are and deduplicate only within the result being built. And skip the work when repeats are a small share of input tokens.